On Monday, Mei, a front-end developer, finds that the browser in Claude Code still opens her app's local development server but won't load outside sites. A colleague in sales says Claude still works fine on his Chrome tabs.

Both observations match one change: an Owner or Primary Owner of their Team or Enterprise organization turned off **Built-in browser** in **Organization settings > Capabilities**. When Claude's built-in browser is off, neither users nor Claude can open it. Claude in Chrome, the extension that works on pages already open in Chrome, isn't affected, which explains the colleague's experience. On the latest Claude desktop app, the browser in Claude Code then opens only local development servers, which explains Mei's. To have the built-in browser back, she asks an Owner or Primary Owner to turn the setting on again.